**Q: New admin here. I'm working through the rollout checklist for putting Claude Code behind our company's LLM gateway. Where do the exact technical requirements come from?**

They come from the Claude Code gateway compatibility guide. "Roll out an LLM gateway for your organization" is the admin checklist, and it relies on the compatibility guide as its technical reference. That guide is written for operators configuring a gateway product, and it covers the endpoints Claude Code calls, the headers and body fields the gateway must forward, and which features break when they are stripped. Developers who only need to authenticate with a credential you hand out should use "Connect Claude Code to an LLM gateway", which has per-developer configuration and a troubleshooting table. The Claude apps gateway, Anthropic's self-hosted gateway, serves its own endpoint reference at `GET /protocol`.